**`betas` and `block_binding` together in a Python call**

`client.beta.messages.create` in the Anthropic Python SDK drops invalid thinking when it gets two arguments: `betas` with `thinking-binding-controls-2026-08-01`, and `thinking` with `block_binding` set to `{"prefix_mismatch_behavior": "drop_block"}`. Thinking blocks that fail the prefix check, because `system`, `tools`, or earlier messages changed, are then removed and the request succeeds. The setting covers only this call.

```python
import anthropic

client = anthropic.Anthropic()

def send(messages):
    response = client.beta.messages.create(
        model="claude-opus-5-6",
        max_tokens=16000,
        thinking={
            "type": "adaptive",
            "block_binding": {"prefix_mismatch_behavior": "drop_block"},
        },
        messages=messages,
        betas=["thinking-binding-controls-2026-08-01"],
    )
    print(len(response.input_transformations or []))
    return response
```